To save database space, a car buying assistant trims the long, unreadable strings out of Claude's replies before storing chat history. Since that change, any second question after an online lookup is rejected.

The trimmed strings are `encrypted_content`, a field on each result from the web search tool. The Messages API decrypts it in later requests to put the search results back into Claude's context. When the field is absent or altered, the request fails with a 400 validation error.

The rule is to return the assistant's content blocks exactly as they arrived. In Python:

```python
messages.append({"role": "assistant", "content": response.content})
messages.append({"role": "user", "content": "Which of those has the longest range?"})

response = client.messages.create(
    model="claude-opus-5-6",
    max_tokens=4096,
    messages=messages,
    tools=[{"type": "web_search_20250305", "name": "web_search", "max_uses": 5}],
)
```

Stored history must keep every block whole, with no truncation of the encrypted field.